**I assumed the myiDecide Builder plugin for Claude only touches presentations I already have. Can't start from scratch, correct?**

That assumption is mistaken, because it does both. The myiDecide Builder plugin from iDecide Interactive, listed in the Claude marketplace, includes a skill named `idecide-presentation-builder`. According to its description, the skill builds or edits interactive myiDecide presentations directly in the myiDecide Builder at my.idecide.com. It runs a full intake, and as part of that it asks whether you are building a new presentation or editing one. Creating the new presentation is also among the steps that the intake covers, so starting fresh is a supported path alongside editing.